Uploading a CSV and questioning it in natural language, getting help with writing that ranges from scripts to technical documentation, and chaining multiple Claude calls to handle a complex task: Anthropic named all three as things early users had built. Its July 25, 2025 article grouped these data analysis apps, writing assistants, and agent workflows among community ideas for Claude-powered artifacts in the Claude app.